**Seems easier to default to `repo:your-org/your-repo:*` in my Anthropic federation rule for GitHub Actions. Any reason not to?**

Don't make it your default. In Workload Identity Federation, the federation rule decides which workflow runs can authenticate to the Claude API, so it should match just the runs you intend to trust and be as narrow as the workload permits. For pushes to `main`, set `subject_prefix` to `repo:your-org/your-repo:ref:refs/heads/main`.

The wildcard is justified only when one rule has to accept several event types from the same repository. That need arises because the last segment of the token's `sub` claim differs by event: it can be `ref:...`, `environment:...` or `pull_request`. In that situation, loosen `subject_prefix` to `repo:your-org/your-repo:*` and pair it with a `claims.ref` constraint in the rule's `match` block.